# The breaker tripped: five questions from the on-call administrator

These answers cover Inference hooks, the Claude Enterprise feature that holds prompts and tool calls until an AI security server chosen by the organization returns an allow or deny verdict.

**What just happened?**
Your server produced sustained webhook failures, so the circuit breaker tripped and enforcement stopped. Anthropic no longer sends inspected requests to the server, and each one is treated according to your **Failure handling** choice.

**Why are all my users blocked?**
You have **Block the request** selected. With that choice, users stay blocked until the breaker resets.

**How was I supposed to find out?**
Administrators get a notice in the claude.ai notification center. The Activity Feed also receives a single `inference_hooks_circuit_breaker_tripped` activity for the trip, however many requests are affected, and a SIEM that ingests the feed can alert on it. That activity is written only if the Compliance API is enabled for the organization.

**Do I have to do anything, or will it recover?**
It can recover unaided, provided no Inference hooks setting has changed since the trip. Three minutes after the trip, Anthropic begins sending background test requests, at most about one per minute, with no user request involved. Any valid verdict, allow or deny, resets the breaker and resumes enforcement. Anything else leaves it tripped, and testing continues. The test is a prompt, so a files-only server has to answer it too. To recover by hand, repair the server first, then turn **Enforce verdicts** back on.

**Would switching the whole feature off and on help?**
Turning **Allow for your organization** off under **Data and privacy** stops all checks and makes the settings unavailable, while keeping the endpoint configuration, custom headers and signing secret. Turning it on again clears the trip but forces **Enforce verdicts** off, so you still have to re-enable enforcement.